Kenji is building an assistant that handles booking questions for a climbing gym. Sending messages is only half of the job, since climbers need somewhere to write to, and he would rather not point them at his personal mailbox.

Bird says its plugin in the Claude marketplace lets Claude own communication endpoints instead of only sending through them. An endpoint here is something people can reach, such as an email address or a phone number. According to Bird, Claude can claim a durable email address for its agent in one call and then answer what arrives there.

For Kenji, the steps are to connect Bird to Claude, signing in with his Bird account, and ask Claude to claim an address for the agent. Bird's own suggested wording for agent builders is "Claim yourself an email address and reply to whatever arrives."